Suppose a platform engineer installed a research preview MCP tunnel with a Tunnels API key and now needs that key revoked before migrating. In Claude Enterprise this is a request to send to an Owner, a term that covers both Owner and Primary Owner. The request can name the exact place to click: the **Manage keys** control under **Tunnels API**, on the **Organization settings > Tunnels** page.